**Q: As I understand it, the agents in the Claude Security plugin's attack surface analysis are sandboxed, so they physically can't run code or reach the network. True?**

Not true. The agents in the attack surface analysis of the Claude Security plugin for Claude Code are told to read your code, to build, install and run none of it, and to make no network call. Those are instructions, not an enforced boundary. The analysis runs in your Claude Code session under the same trust model as a Claude Security scan, which runs under your permissions with no isolation added by the plugin. As for permissions, the skill pre-approves reads of any file, and it pre-approves no write and no command.